The Finance plugin for Claude Cowork streamlines finance and accounting workflows, from journal entries and reconciliation through financial statements and variance analysis. It is meant to speed up audit prep and month-end close. The plugin ships with the `/journal-entry` skill plus seven other close-week skills, and it already knows how to match across ledgers and how to structure a journal entry. Those skills serve as a starting point that a team can later customize.